**We put everyone on the staggered channel for Claude Desktop, so I'd expect all machines to lag behind. Some don't. Does the setting really cover every install?**

It does not. The `releaseChannel` managed-configuration key (since version 3.1623.0) chooses between `stable`, where devices take each release as it rolls out, and `staggered`, typically 7 to 14 days behind. Two groups fall outside it.

First, the key has no effect on Linux installs or on Microsoft Store installs of Claude Desktop. Second, users who sign in to Claude.ai follow `stable`, unless their organization manages Claude Desktop from the Admin Console. For each machine that ignores your `staggered` value, check its operating system, where the app was installed from, and how its user signs in.